A director of operations at a furniture maker has two problems on her desk. This week's shipments need decisions, and the board also wants to know what the company's supply network should look like in the years ahead. She would rather not work with a separate tool for each.

Optilogic, listed in the Claude Marketplace as "AI-driven supply chain design and decision intelligence," is aimed at both problems. It connects Claude to the Optilogic platform, which the listing says supports faster, better tactical decisions within the supply chain a company has today and the design of the supply chain it needs for tomorrow. To start, she opens the Optilogic page at claude.com/marketplace/plugins/optilogic and selects Add to Claude. She needs a free or paid Optilogic account and is redirected to Optilogic to sign in and authorize access.